The `header` of an AskUserQuestion question is its short label, and the interactive-commands reference of the plugin-dev plugin's command-development skill (anthropics/claude-plugins-official) says it should be at most 12 characters for clean display. AskUserQuestion is the tool that Claude Code slash commands use to ask the user questions with options. An example from that reference pairs a full question with a brief header:

```markdown
Question: "How would you like to set up?"
Header: "Setup type"
```